**Picking up default AWS or Google credentials in Rust**

If a Rust program should reach Claude on a cloud platform using the default AWS or Google credentials, the choice of constructor matters. Starting from `Client::builder()` performs no credential search at all. In the `anthropic` crate, the Claude API Rust SDK, the lookup happens when you begin with the platform's own `Client::from_env()` or with its `ClientBuilder::from_env()`, which allows further settings before `build()`.

```rust
use anthropic::platforms::bedrock_mantle::ClientBuilder;

let builder = ClientBuilder::from_env(); // finds default AWS credentials
let client = builder.region("us-east-1").build()?;
```